Kwame is a data engineer writing a loop that copies every vault record from the Claude API into a reporting table. He is unsure where the records sit in the response and how the loop should know when to stop.

A response from the beta List Vaults endpoint, `GET /v1/vaults`, has two fields. The `data` field is an array of `BetaManagedAgentsVault` objects, holding the vaults on the current page. The `next_page` field is a pagination token, a string that leads to the next page, and it is null when there are no more results.

His loop follows from those two fields. It reads the vaults out of `data`, then checks `next_page`. When `next_page` holds a string, the loop sends it as the `page` query parameter of another request. When it is null, the copy is complete.